# How to find out why compaction failed in Claude Desktop on 3P

Compacting means shortening a conversation by summarizing it. In Claude Desktop on third-party (3P) with an LLM gateway, a failed summary request makes Claude Code report `Prompt is too long · automatic compaction failed: …`, and the app shows the card `Your context window is full`. In the Claude tab, the card adds `Couldn’t compact this conversation to free up space. Try again, or start a new session.` On versions earlier than 2.37337, a task shows `This conversation is too long to continue. Start a new session, or remove some tools to free up space.` instead.

1. Open the gateway's logs and find the session's last `POST /v1/messages` request before the failure.
2. Match the error in its response to a cause.

| Error | Cause | Action |
|---|---|---|
| Timeout, `504`, `524` | A proxy or load balancer closed the summary response early | Review streaming and timeouts on the route |
| `401`, `402`, `403` | Expired gateway credential or spent user quota | Sign in again or issue a new key; raise the quota |
| `400` with the gateway's own text | The gateway rejected the request, for example on its own request-size or token limit | Raise or remove that limit for these requests |

3. For `API returned an empty or malformed response`, look for a second request. After certain streaming failures, such as a stream that stops partway, Claude Code resends the summary request with `stream` set to `false`. That request received a success status with a body that wasn't a Messages API response: an empty body, an HTML page, server-sent events, or JSON in another format. Check what the gateway returned. If the logs don't contain the request, something in front of the gateway answered, such as a proxy, firewall, or sign-in page.